A financial summary slide, as described by the pitch-deck skill's content mapping reference in Anthropic's anthropics/financial-services repository, typically has five content areas. They are key metric callouts showing headline figures, a historical financials table of actuals, a projected financials table of estimates, growth rates and margins, and optional trend charts. The key metrics that the reference names for this slide type are Revenue, Growth %, Margins and EBITDA.